**Some of our devs run Claude Code through Bedrock or with API keys in their shell. Can IT stop that, or do we just have to ask nicely? We're rolling out the HIPAA configuration.**

IT can enforce it. Managed settings, the Claude Code settings that an administrator deploys for the organization, can block cloud providers and gateways. They can also block credentials supplied through `ANTHROPIC_API_KEY`, `ANTHROPIC_AUTH_TOKEN`, or `apiKeyHelper`.

Use them when a computer has a connection that isn't eligible for the HIPAA configuration, which is the Claude Enterprise setting for organizations with a Business Associate Agreement (BAA). Only sessions that sign in with a Claude Enterprise account and connect directly to the Claude API are eligible. On other connections Claude Code keeps running without applying the configuration.